A worker given the query stem round2_q3 is told to start by reading DIR/round2_q3.md, to keep writing into DIR/round2_q3.answer.md while it works, and to end that file with one exact line regardless of how the attempt turned out:

```
=== END OF ANSWER round2_q3 ===
```

Other stems, such as extra_q1, r3_q2 and r3_verify, fill the same {Q} slot, and DIR is the run directory's absolute path. The verbatim problem statement comes last in the message. This is the fixed worker prompt of `/math-proof:siege`, a skill in the math-proof plugin for Claude Code.